**I recall roughly how much caching and batching are supposed to save on the Claude API. Offline today, so can I quote those percentages?**

Leave the percentages out. The measured expectations for Claude API cost levers, such as prompt caching and batch processing, come from Anthropic's current Cost Optimization page, and a remembered figure doesn't replace it. When that page can't be fetched, size each lever in relative buckets with no figures: rank one as a large expected saving, another as medium and another as small. State in the report that the fetch failed.

There is one narrow exception. If the person you're reporting to still wants a number, it may appear, labeled "unverified - from memory" everywhere it shows up.